An IT administrator at a regional hospital network is writing a small inventory script and wants to start from the top: which sets of users can she pull up at all? She has no identifiers yet, so a lookup for one specific entry would not help her.

The Claude Compliance API answers this with its List Compliance Groups endpoint. It uses the GET method on a path with no group identifier in it:

```
GET /v1/compliance/groups
```

Because the path stops at `groups`, she does not need to know a `group_id` beforehand. The other two endpoints for groups in the Compliance API, the one that gets a single group and the one that lists a group's members, both place a `group_id` in the path. Listing groups is the one call among the three that does not.